Reading the concept document Claude wrote for her generated poster art, a festival organizer notices that it keeps returning to how carefully the code should be made, and asks whether that is a slip. It is required by the algorithmic-art skill in Anthropic's anthropics/skills repository. The document is an algorithmic philosophy, a written aesthetic movement that is then expressed as p5.js code.

The skill says the philosophy must stress multiple times that the final algorithm should appear as though it took countless hours to develop, was refined with care, and comes from someone at the absolute top of their field. It calls this framing essential and suggests repeating phrases like "meticulously crafted algorithm," "the product of deep computational expertise," "painstaking optimization," and "master-level implementation."